**Q: Someone told me vouch-judge in the Vouch plugin does head-to-head comparisons, two candidates at a time. Is that so? And could I give it two SKILL.md files?**

Yes to both. vouch-judge compares two candidates under a named judging criterion and returns a winner verdict. SKILL.md files are among the accepted candidates, along with prompts, subagent definitions, settings/MCP configs, hooks and pipeline.md files, which describe the stages of a vouch pipeline. Two versions of a SKILL.md file would therefore be compared under the named criterion, with the verdict stating which one wins. Vouch is a plugin in the Claude marketplace.